**Does the bar graph on page 9 reach the model?**

It does. A PDF sent through the Claude Messages API is not reduced to a plain text dump that drops the figures. Each page becomes a picture, and the words pulled from that page travel along with it, so `claude-opus-5-6` or any other active Claude model can be asked what the graph shows and what the caption says. This pairing of image and text is how PDF support works. Since it depends on vision, expect the same limits as with other image-understanding tasks.